For a nightly PHP script that prepares a farm's market-day briefing, the operator wants console output showing Claude's text and the name of every function it used along the way.

The Claude PHP SDK's beta tool runner runs the tools and yields each message, so the script only inspects content blocks. `toolRunner` takes named arguments, with `BetaRunnableTool` objects in `tools`; this call uses `claude-opus-5-6`.

```php
$runner = $client->beta->messages->toolRunner(
    maxTokens: 1024,
    messages: [
        ['role' => 'user', 'content' => "What's the weather like in Paris? Also, what's 15 + 27?"],
    ],
    model: Model::CLAUDE_OPUS_5_6,
    tools: [$getWeather, $calculateSum],
);

foreach ($runner as $message) {
    foreach ($message->content as $block) {
        switch (true) {
            case $block instanceof BetaTextBlock:
                echo $block->text, "\n";
                break;
            case $block instanceof BetaToolUseBlock:
                echo "[Tool call: {$block->name}]\n";
                break;
        }
    }
}
```

A `BetaTextBlock` carries its words in `$block->text`, and a `BetaToolUseBlock` carries the tool's name in `$block->name`. Both classes are in `Anthropic\Beta\Messages`.